**Response ratings and Anthropic support access**

To learn if an organization's members are allowed to rate Claude's responses and send those ratings to Anthropic, look for the admin label "Rate chats". In the Compliance API's Get effective organization settings response, this is the boolean `claude_ai_feedback_collection_enabled`. To learn if the setting for Anthropic support access to Claude Code sessions is switched on, read `claude_ai_ccr_support_sharing_enabled` from the same response. The endpoint gives enforced values, which may differ from what the admin console shows as configured.